A `tool_use` block and its answering `tool_result` cannot have a content-carrying system message between them. In an agentic loop on the Claude Messages API, where Claude requests a tool and the application returns its output, a `role: "system"` entry in that gap produces a 400 error. On supported models such as Claude Opus 5.6, the entry belongs after the `user` message with the results and before Claude's next turn:

```json
[
  {"role": "user", "content": "Run the test suite and fix any failures."},
  {"role": "assistant", "content": [{"type": "tool_use", "id": "toolu_01", "name": "run_tests", "input": {}}]},
  {"role": "user", "content": [{"type": "tool_result", "tool_use_id": "toolu_01", "content": "12 passed, 0 failed"}]},
  {"role": "system", "content": "This app received the following while you were working. utils.py changed on disk."}
]
```